**Hybrid Retrieval in a RAG Pipeline**

A retrieval-augmented generation (RAG) pipeline has to find the text chunks that best answer a user's question. Two common methods do this differently. Semantic search uses vector embeddings to match on meaning. Lexical search, using BM25, matches on exact keywords. A multi-index or hybrid pipeline runs both and combines them into one search, so that semantic understanding and exact keyword matching both contribute. The result is more accurate and more robust retrieval than either method gives alone, across a wider range of query types.

The Claude Academy course on Claude with Google Cloud's Vertex AI builds such a pipeline in Python from two index classes, `VectorIndex` and `BM25Index`. Their APIs are nearly identical. Each has an `add_document()` method that adds a text chunk and a `search()` method that returns chunks along with scores. Because the two classes look the same from outside, one wrapper class named `Retriever` can hold both.

The `Retriever` works as a coordinator. When a question arrives, it passes the query to each index, gathers what each one returns, and merges everything into a single ranked list.

Merging is the difficult step. Vector search reports cosine similarity scores, BM25 reports relevance scores, and numbers from these two scoring systems cannot simply be combined. The pipeline therefore uses Reciprocal Rank Fusion (RRF), a technique that sets the raw scores aside and looks at each chunk's position in each result list: first, second, third and so on. Those rank positions determine the final order.